**Q: Is there anything in Anthropic's legal plugins that drafts a privacy impact assessment, or would I get a generic template?**

Yes, and it is designed to avoid the generic result. The privacy-legal plugin in Anthropic's GitHub repository anthropics/claude-for-legal includes a skill called `pia-generation`. It generates a Privacy Impact Assessment (PIA) for a new feature, product or processing activity, written in your team's house format. That format comes from the seed PIA, an assessment your team is happy with, which the plugin reads during its cold-start interview on first run. The skill reuses the structure it learned there, so the new PIA resembles the others your team produces. As with every output of the plugin, the result is a draft for attorney review and not a legal conclusion.